Reviewers who need a plugin version's files cannot fetch them while their Claude Enterprise organization's customer-managed encryption key is unavailable. The attempt ends in HTTP `400`, carrying either `cmek_key_network_blocked` or `cmek_key_disabled`. The affected call is the Plugins API archive download, `GET /v1/organizations/plugins/{plugin_id}/versions/{version}/content`, and it stops failing this way once the key is restored.